**Disabling the MCP connector across an organization**

An organization admin can shut off Claude's beta MCP connector, which links API requests to remote Model Context Protocol (MCP) servers, for the whole organization. Access starts out enabled, so disabling it takes a deliberate step, and up to an hour may pass before the change applies. On the Claude API, Claude Platform on AWS, and Claude Models on Google Cloud (Anthropic managed), the admin opens the Claude Console, goes to **Capabilities**, and switches off **Allow access to the MCP connector**.